**Worked example: from a client email to a meeting invite with Claude in Microsoft 365**

This example follows one conversation with Claude, the add-in that runs inside Outlook, Word, Excel and PowerPoint, as it moves through all four apps.

**Step 1, Outlook to Word.** A client brief lands in a consultant's inbox. She writes:

> Open the brief in Word and start the memo from our firm template.

Word launches with the attachment open, and the email thread is already loaded in the sidebar. Claude therefore knows what the sender asked for without being told again.

**Step 2, Word to Excel.** Partway through the memo, she needs the numbers behind one of the options:

> Build the market-sizing model behind option 2.

Excel opens. Claude takes the assumptions from the brief it just read in Word and builds a multi-tab model whose formulas she can inspect.

**Step 3, Excel to PowerPoint.** With the model in place, she asks for slides:

> Turn this into the steering-committee deck in the client template.

The deck is built in the slide master, which is the template layout that governs the look of the slides. Its charts are native and editable, and they carry the updated numbers from Excel.

**Step 4, back to Outlook.** The team needs to review the work:

> Find 30 minutes with the team before Thursday.

Claude drafts the invite with the attendees filled in. It does not send the invite; the draft waits until she clicks Send.